To see how your Claude API rate limit usage has changed over time, or to follow your caching rates across a period, open the Usage page of the Claude Console. The feature there that displays both measures is the set of rate limit charts. Anthropic added these charts to the Console on September 5, 2025.